The A4 worked example for `to_relative_coordinates` traces one table corner from a Claude API response back to a 1075x1520 page image. With standard-tier defaults, the Python helper calls `resized_size` (your function for the size Claude resizes to), gets 924x1307, and divides the returned point (462, 653.5) by it. Multiplying the fractions by the original dimensions gives the corner's position on the upload.

```python
def to_relative_coordinates(x, y, original_width, original_height,
                            max_edge=1568, max_tokens=1568):
    resized_w, resized_h = resized_size(
        original_width, original_height, max_edge, max_tokens
    )
    return (x / resized_w, y / resized_h)

rel_x, rel_y = to_relative_coordinates(462, 653.5, 1075, 1520)
print((rel_x * 1075, rel_y * 1520))  # (537.5, 760.0)
```